The Planning Center listing in the Claude marketplace includes two tools whose names end in `_create`. One is `people_form_submissions_create` and the other is `people_notes_create`. Both belong to the family of tools prefixed `people_`. Each sits in the list directly after a tool with the same name minus the suffix, namely `people_form_submissions` and `people_notes`.